**`linked_organization_spend_limit_reached` names no specific limit**

The `402` code `linked_organization_spend_limit_reached` in Claude Platform linked billing (beta) leaves the cause unstated. On `/v1/messages` it looks like this:

```json
{
  "type": "error",
  "error": {
    "type": "billing_error",
    "message": "...",
    "details": {
      "error_code": "linked_organization_spend_limit_reached"
    }
  }
}
```

Someone at the customer with the Admin or Billing role should review three Claude Console places: the cap for your app under Linked platforms, the organization's monthly limit under Spend limits, and the credit balance on the Billing page. A cap set on your app's page replaces their default cap for all linked platforms.